# Why a Claude API response ended: the `stop_reason` field

A response from the Claude API Messages endpoint reports why the model stopped generating in a field named `stop_reason`. In the TypeScript SDK (`@anthropic-ai/sdk`), you read it as `response.stop_reason` on the result of `client.messages.create`. The field has seven values, and they can be studied in three groups.

**Generation reached an end point or a limit.** The value `end_turn` means that Claude finished its response naturally. The value `stop_sequence` means that generation hit a custom stop sequence. The value `max_tokens` means that the output ran into the request's `max_tokens` limit, and the remedy is to raise that limit or to use streaming.

**The work is meant to continue.** With `tool_use`, Claude wants to call a tool, so the application executes the tool and carries on with the conversation. With `pause_turn`, the model has paused and can be resumed, which happens in agentic flows.

**The request did not produce the wanted output.** The value `refusal` means that Claude declined for safety reasons, and the response's `stop_details` object holds more information. The value `schema_enforcement_failed` means that the output never matched the schema that the developer supplied. The application discards that output and runs no tools.

```typescript
import Anthropic from "@anthropic-ai/sdk";

const client = new Anthropic();
const response = await client.messages.create({
  model: "claude-opus-5-6",
  max_tokens: 16000,
  messages: [{ role: "user", content: "What is the capital of France?" }],
});
console.log(response.stop_reason);
```

The complete set to handle is `end_turn`, `max_tokens`, `stop_sequence`, `tool_use`, `pause_turn`, `refusal` and `schema_enforcement_failed`.